**Q: I changed a push notification setting in Claude Code and got a note that it "may not be saved to your account". Did it save or not? How can I tell?**

The message leaves that open, so you have to check. Open the Claude mobile app and look at the setting there; that is how you confirm whether your change was saved. This applies when Claude Code shows text containing `may not be saved to your account` right after you change a push notification setting. The phrase "may not" signals uncertainty rather than a definite failure, which is why the mobile app check is the step to take.